**Time-to-event endpoints in the clinical-trial-protocol skill's sample size text**

Anthropic's clinical-trial-protocol skill provides a template in protocol Section 9.2, Sample Size Determination, for use if the primary endpoint is time-to-event, such as survival or time to progression. It states the median time in months for the control group (M1) and the treatment group (M2), and the hazard ratio (HR) calculated from those medians. The statistical test is the log-rank test. Also stated are the accrual period, the follow-up period, the number of events required, the sample size per arm and the total enrollment target.